**Is there any part of my `messages` array that won't reach Claude in the order I wrote it? Python, OpenAI SDK.**

Yes: the system and developer prompts. Most OpenAI SDK inputs map directly onto Claude API parameters, and these are one distinct difference. Claude's OpenAI SDK compatibility layer collects every `system` and `developer` message from any position in the chat, joins them with a single newline (`\n`), and supplies the string as the top-level `system` field, ahead of all messages. This is called hoisting.

```python
messages=[
    {"role": "system", "content": "You are a travel assistant."},
    {"role": "user", "content": "Suggest a weekend trip."},
    {"role": "system", "content": "Answer in two sentences."},
]
```

With this list, the `system` field becomes `"You are a travel assistant.\nAnswer in two sentences."`, and the user message comes after it.